**Q: Validation loss on my scVI model has started climbing. I figure it just needs more epochs to settle down?**

More epochs would go the wrong way. Rising validation loss is the sign of overfitting, and the scvi-tools troubleshooting guide in Anthropic's Bio-Research plugin (anthropics/knowledge-work-plugins) attributes overfitting to a model that is too complex or has been trained too long. The guide offers three fixes: turn on early stopping with a patience of 10, add regularization through a dropout rate of 0.2, or reduce complexity by using a single layer.

```python
# 1. Enable early stopping
model.train(early_stopping=True, early_stopping_patience=10)

# 2. Add regularization
model = scvi.model.SCVI(adata, dropout_rate=0.2)

# 3. Reduce model complexity
model = scvi.model.SCVI(adata, n_layers=1)
```